Restarting a bot need not mean provisioning its agent and environment again. The Slack data analyst bot in the Claude Cookbook, written in Python on Claude Managed Agents, refers to resources that were created earlier by a companion notebook. It identifies the environment by ID alone and the agent by ID plus version, with the version cast to an integer through `int(os.environ["ANALYST_AGENT_VERSION"])`. The agent's ID and version end up in a dictionary named `ANALYST_AGENT`, and the environment's ID in `ANALYST_ENV_ID`.